An hour went into rechecking signing keys for a coffee-roastery wholesale agent before the developer noticed a pattern: the partner's MCP server won't even list its tools without a stored secret. Her gateway test on self-hosted Claude Managed Agents had failed on every attempt.

That failure is expected. `cma-server check-gateway` sends valid and invalid agent tokens (short-lived JWTs that name an agent), but it never sends a vault credential, the stored secret. Against a receiver that requires the credential to list tools, the command always fails. Test that receiver in a Managed Agents session instead, with an MCP server entry that sends both:

```yaml
mcp_servers:
  - type: url
    name: tickets
    url: https://mcp-gateway.example.com/tickets
    agent_token_header:
      audience: https://mcp-gateway.example.com
```

One gap remains. Neither the command nor a session shows that the receiver rejects a vault credential sent without an agent token. Ask the receiver's owner to confirm that.